**The jira-api skill's rule for attachment file names**

The jira-api skill in Anthropic's claude-tag-plugins repository says to upload a Jira attachment by sending the file on stdin, under a plain name you typed yourself, along with its `type` (`application/octet-stream` if unsure). It rules out `file=@NAME` and putting the original name in `filename=`, since curl reads `,`, `;` and `"` in a name as more files and options. For a file someone else named, it says to get the path into `$f` with `find DIR -type f`, which skips symlinks, and redirect it with `< "$f"`.

```bash
curl -F "file=@-;filename=screenshot.png;type=image/png" -H "X-Atlassian-Token: no-check" URL < "$f"
```